At Samuel's company, the tooling group provisions sandboxes through Daytona. He has a research agent working in a local container and has been told that it must run there before other teams can try it. He expects to restructure the code.

No restructuring is needed for the Claude Agent SDK research agent in the Claude Cookbook's "Hosting your agent" notebook. The same `hosting/Dockerfile` is used, with the image named `research-agent`, and a few lines of Python create the sandbox and start the server:

```python
from daytona import Daytona, CreateSandboxFromImageParams

sbx = Daytona().create(CreateSandboxFromImageParams(image="research-agent"))
sbx.process.exec("./hosting/entrypoint.sh serve")
```

The deployment exposes port 8000 and gives Samuel a URL. Sessions, the conversation records that the SDK writes to disk so they can be resumed, persist when he mounts something at `/data`.